# Decision Guide: Fix Memory Problems in the Prompt or in the Handler?

The Claude API memory tool (`{"type": "memory_20250818", "name": "memory"}`, stable, no beta header) has two places where a developer can shape results on a supported model such as Claude Opus 5.6 (`claude-opus-5-6`). The prompt influences what Claude asks to store under `/memories`. The handler, which is the application code that runs each command, determines how requests are carried out.

**Memory holds off-topic notes: change the prompt.** A line such as "Only write down information relevant to <topic> in your memory system." guides what is saved.

**Stale or redundant files pile up: change the prompt.** Organization is already covered by the tool description, so nothing is needed by default. When clutter persists, ask Claude to keep the content up-to-date, coherent and organized, to rename or delete files that no longer matter, and to avoid new files unless necessary.

**A `str_replace` call has no `new_str`: change the handler.** The call is valid, because that field is optional:

```json
{
  "command": "str_replace",
  "path": "/memories/preferences.txt",
  "old_str": "Favorite color: blue"
}
```

Delete the matched text without a replacement. Then return `"The memory file has been edited."` and a snippet of the file with line numbers, as for any successful replacement.

**An `insert` points past the end of a file: change the handler.** Valid `insert_line` values run from `0` through the number of lines, so a 5-line file accepts `0` to `5`. For a value of `9`, return ``"Error: Invalid `insert_line` parameter: 9. It should be within the range of lines of the file: [0, 5]"``.

**An edit targets a directory: change the handler.** Neither `insert` nor `str_replace` applies to directories, and the recommended response is a "file does not exist" error.